**Startup checks: what they enforce and where they fall short**

Startup checks keep a self-hosted Claude Managed Agents sandbox on Kubernetes from starting if it can connect to an address that should be blocked. Whatever `egress.mode` is set to, the sandbox tests the cluster's API Service and cloud metadata services. Their coverage has a gap: when a network policy grants cluster DNS to sandboxes, the checks can miss that access. Run the DNS checks from the documentation in your release's archive as well, once when you install and again whenever your policies change.